A third-party provider, meaning Amazon Bedrock, Google Cloud's Agent Platform, or Microsoft Foundry, can supply Claude to the Claude Code extension for VS Code, but some features drop out. Anything that needs a claude.ai account is unavailable in that setup. Examples include plan usage bars, voice dictation, and resuming cloud sessions.